The `container.skills` parameter is how a request uses Agent Skills on Claude Platform on AWS, exactly as on the first-party Claude API. It serves both pre-built Skills and custom ones. All of the pre-built Skills, which cover PowerPoint, Excel, Word and PDF, work on the platform without extra setup.